Which tests should a spreadsheet-formula helper be tuned against? Its developer has several sets for the Claude-powered tool: lookup formulas, date arithmetic and open-ended "clean my sheet" requests. She is editing a reference file that the agent reads, and she can't afford to iterate on everything.

Given a choice of eval or slice (a subset of cases), the `/claude-api hillclimb` workflow picks the one with the most signal per token. Three properties decide it:

1. The tuned mechanism drives the score. Disabling the reference file and re-running should produce a real drop.
2. Run-to-run variance is low at small rep counts, so a few repeated runs give similar scores.
3. The mechanism can be inspected, through something like a tool-call trace or an artifact that the variant wrote and reused.

She checks each set against all three and climbs on the one that does best.